External tools can be connected to Claude Code Desktop, the Code tab of the Claude desktop app, to bring your workflow together. GitHub, Slack, and Linear are examples of such tools. Connected tools can also feed a scheduled task (a recurring automatic run of Claude), such as a briefing that pulls from them. The Code tab is available with a Pro, Max, Ultra, Team, or Enterprise subscription.